Three pieces of information prepare a design for review. One is the work itself, shared as a Figma URL, screenshot or detailed description. Another is the context, meaning what it is, its intended audience and its stage (exploration, refinement or final). The last, marked optional, narrows attention with a request like "Focus on the onboarding flow" or "Focus on mobile". These are the inputs that the design-critique skill in Anthropic's Design plugin, from anthropics/knowledge-work-plugins, requests of its user.